**Q: What goes in the `demand-letters/` folder of the litigation-legal plugin?**

A: In the Litigation Counsel plugin (`litigation-legal`), part of Anthropic's claude-for-legal GitHub repository, `demand-letters/` is where pre-litigation demand work lives. It stores the work product for every demand letter the counsel sends. Five kinds are named:

- payment demands
- breach/cure notices
- cease-and-desist letters
- employment separation demands
- preservation demands

Each letter has a subfolder of its own there, holding the intake notes, the drafts and the post-send checklist. As with all of the plugin's output, the letters are drafts for attorney review rather than legal conclusions.